**Putting away one finished line of work in a session**

A developer at a market research firm runs a coordinating agent that hands subtasks to helper agents. One helper has delivered its summary, and she has been tracking finished helpers in a spreadsheet. She would rather mark that single line of work as put away in the API itself.

The Claude API's beta sessions endpoints for Managed Agents include Archive Session Thread, which targets one thread (an execution thread within a session). The call is `POST /v1/sessions/{session_id}/threads/{thread_id}/archive`. Both `session_id` and `thread_id` are string path parameters, so she needs the ID of the session and the ID of the thread:

```bash
curl https://api.anthropic.com/v1/sessions/$SESSION_ID/threads/$THREAD_ID/archive \
    -X POST \
    -H 'Content-Length: 0' \
    -H 'anthropic-version: 2026-10-21' \
    -H 'anthropic-beta: managed-agents-2026-04-01' \
    -H "Authorization: Bearer $ANTHROPIC_API_KEY"
```